**Q: To save calls, I plan to time the old Claude API setup from my laptop this morning and the new one from our CI server tonight. Fine?**

That comparison won't hold up. Latency varies with traffic load and time of day, so a morning number can't serve as the baseline for an evening one, and switching clients breaks the comparison too.

The rule that `/claude-api latency-optimize` in the claude-api skill follows is to compare within one run. Time the current setup beside the change, on the same tasks, from the same client, and never against an earlier number. Then check the size of the gap. If it falls inside the noise, the verdict is "can't tell", and that is reported as the result.